Bubble Letter Generator is a plugin listed in the Claude marketplace on claude.com. It takes text and turns it into bubble letters, and its listing names four kinds of input: a single name, a list of names, a few words, or the alphabet. The listing page carries an "Add to Claude" link for the plugin, which opens in a new tab.